**How do we get access to the Claude Mythos models? Is there a paid tier that unlocks them?**

Access goes through verification. Claude Mythos 5.2, Mythos 5.1 and Mythos 5 have limited availability: they are open only to organizations verified through Anthropic's verification programs, of which the Cyber Verification Program is one example. To request access, your organization applies to the program that covers its use case.

The three models have published token prices: $8 input and $40 output per million tokens for Mythos 5.2, and $10 and $50 for Mythos 5.1 and Mythos 5. Those figures match Claude Fable 5.2, Fable 5.1 and Fable 5 respectively. A listed price doesn't mean an unverified organization can call a Mythos model.